**Keeping Claude out of a system folder**

Claude keeps pulling machine configuration from `/etc` into answers about an unrelated web app, and sysadmin Gideon wants those reads blocked across his team.

Claude Desktop on third-party (3P) deployments blocks built-in tools through `disabledBuiltinTools` (object array, since 1.2581.0). Each entry is a tool name or a permission rule:

```json
{ "disabledBuiltinTools": [{ "tool": "Read(//etc/**)" }] }
```

The double slash matters: full paths start with `//`, and a relative rule covers only a Code project folder.

The rule has limits. Shell commands don't fully follow file-path rules, and command rules aren't a security boundary. `Bash(…)` rules apply only in Code, and not to `PowerShell`. Only Code's sandbox, tied to `allowedWorkspaceFolders`, hides a denied folder from its shell, and for that Gideon has to deny the full path, as the entry above does.